The privilege-log-review skill in the litigation-legal plugin of Anthropic's claude-for-legal repository uses three markers in its review output, listed under "Marker discipline":

```
[VERIFY: factual assertion about document/custodian/date]
[UNCERTAIN: close privilege call / waiver scope / doctrine question]
[CITE NEEDED: rule, local variant, or authority supporting a call]
```

The first covers facts to be checked, the second covers open privilege, waiver or doctrine questions, and the third covers a call that still needs supporting authority.